# How to page through every file with List Files

The beta Files API of the Claude API lists files through `GET /v1/files`. Each response carries one page of `BetaFileMetadata` objects in `data`, together with a `next_page` cursor, so a full inventory can take several requests.

**Step 1: make the first request.**

```bash
curl https://api.anthropic.com/v1/files \
    -H 'anthropic-version: 2026-10-21' \
    -H "Authorization: Bearer $ANTHROPIC_API_KEY"
```

Besides `anthropic-version`, the endpoint accepts the headers `anthropic-beta` and `anthropic-workspace-id`. All three are optional.

**Step 2: choose a page size.** With no `limit` query parameter, the page size is 20 items. Any value from `1` to `1000` is allowed, so a long list needs fewer round trips at the top of that range:

```bash
curl "https://api.anthropic.com/v1/files?limit=1000" \
    -H 'anthropic-version: 2026-10-21' \
    -H "Authorization: Bearer $ANTHROPIC_API_KEY"
```

**Step 3: follow the cursor.** Read `next_page` from the response and send it back as the `page` query parameter. Here `NEXT_PAGE` is a shell variable that holds that value:

```bash
curl "https://api.anthropic.com/v1/files?limit=1000&page=$NEXT_PAGE" \
    -H 'anthropic-version: 2026-10-21' \
    -H "Authorization: Bearer $ANTHROPIC_API_KEY"
```

Page cursors start with the prefix `page_`, but they are opaque. Pass along exactly the string that the earlier response returned rather than constructing or decoding one.

**Step 4: stop at null.** Repeat step 3 with each new cursor. Once `next_page` comes back as null, no more results remain, and the `data` arrays gathered so far make up the whole list.